**I'm reading through outreach-composer's setup. Which supporting files does it lean on, and what's each one for?**

The outreach-composer skill in Anthropic's small-business plugin lists five reference files:

- `shared/voice-profile.md` holds the owner's voice and is shared by every skill that writes in the owner's name.
- `reference/sequence_patterns.md` gives structure and cadence by scenario.
- `reference/slop_test.md` is the checklist that catches machine-written copy.
- `reference/output_template.md` sets out how sequences are presented for approval.
- `reference/gotchas.md` describes the failure modes that get owners to stop using the skill.

The voice profile sits in the plugin's shared folder, and the skill refers to it as `../../shared/voice-profile.md`. The other four paths begin with `reference/`.